**Choosing a hook event by goal**

To load project context in Claude Code, the event to hook is SessionStart. Holding work to a completion standard is the job of Stop and SubagentStop. For a response to what a tool returned, the event is PostToolUse, and for a check on a tool call that has not yet run, it is PreToolUse. This mapping of goals to events is given as the list of key capabilities in the hook-development skill of the plugin-dev toolkit.